**Q: I assume `/written-consent` just fills in its own stock template, so every company's consent comes out looking the same. True?**

No. Step 3 of the `/written-consent` skill, part of the corporate-legal plugin in Anthropic's claude-for-legal repository, does supply a standard template for a unanimous written consent of a board or committee, meaning an approval signed by all members in lieu of a meeting. The instruction that accompanies it, though, is to use the company's house format. The skill says: "The structure below is the standard — adapt to match the precedent or seed format exactly." Claude is therefore told to reshape the template around the prior consent it found in the consents repository, or around the seed documents when no repository is connected.